The launch checklist for a smart teleprompter, which rewrites a speaker's next lines on the fly, has two open items: apply for access to quicker Claude responses, and find a way to see how much of that allowance is used.

The feature is fast mode, requested with `speed: "fast"`, and the first item may be unnecessary. Some Claude models have a default fast mode rate limit for the usage tiers that qualify, and for those models no fast mode access request is needed. This doesn't cover every model or tier, so the team checks the Rate limits page in the Claude Console (`platform.claude.com/spending/rate-limits`), which shows the organization's fast mode limits.

For the second item, the `anthropic-fast-*` response headers track usage against those limits, which are separate from standard rate limits. Fast mode isn't available on Claude Platform on AWS.